A support lead at a bicycle retailer has a script that pulls candidate help articles for each customer question. She wants Claude to put the best few on top and is unsure what to include in the request.

What she needs is a re-ranking prompt, the prompt that asks Claude to reorder search results after a hybrid vector and BM25 keyword search. The Claude Academy course on Claude with Google Cloud's Vertex AI keeps its structure simple. The prompt gives Claude the user's question and all the candidate documents, each paired with an id. It then asks Claude to select the k most relevant documents for answering that question, where k is the number of results wanted, in order of decreasing relevance. If she sets k to three, she is asking Claude for three articles, listed from the closest match to the customer's question downward.